`beta.skills.versions.retrieve()` in the Anthropic Python SDK fetches the details of one version of a Skill, a package of instructions, code and resources used with the Claude API. It takes `skill_id` and `version`, and the result includes the skill's `name` and `description`. In the Claude Cookbook tutorial of October 14, 2025, this beta call runs on a client that sends the `anthropic-beta: skills-2025-10-02` header.

```python
from anthropic import Anthropic

client = Anthropic(
    api_key=API_KEY, default_headers={"anthropic-beta": "skills-2025-10-02"}
)
for skill in client.beta.skills.list(source="anthropic").data:
    version_info = client.beta.skills.versions.retrieve(
        skill_id=skill.id, version=skill.latest_version
    )
    print(version_info.name, version_info.description)
```